After rewording her request four times, a product manager still gets a bland launch summary and suspects she hasn't found the right phrasing. Austin Lau of Anthropic, writing in June 2026 about Claude Cowork (the workspace in the Claude desktop app for delegating tasks), points to a different cause. In his view, what separates a mediocre Claude Cowork output from a great one "is almost never your prompt, but whether you're providing enough rich context for Claude to work with." Following that advice, she would stop polishing sentences and supply material instead. Claude Cowork accepts dropped-in files, a folder on the computer, and connected apps such as Slack, Gmail or Notion. She could point Claude at the launch folder and connect the Slack workspace where the team discussed it, then describe the summary she wants.